**Telling Claude about widget state without a chat bubble**

Some state in an MCP app widget, the interactive UI rendered inline in a conversation, is useful for Claude to know but too minor for a visible message. A note that the user is looking at orders from the last 30 days is one example. Calling `app.sendMessage` would put it in the chat. For a silent update, the messaging reference of Anthropic's `build-mcp-app` skill (`mcp-server-dev` plugin) points to another `@modelcontextprotocol/ext-apps` method, `app.updateModelContext`.

```js
app.updateModelContext({ content: [{ type: "text", text: "Currently viewing: orders from last 30 days" }] });
```